"Ship your first Managed Agent" is a session at Code with Claude. It is a build session: participants build and ship a working incident-investigator agent, meaning an agent whose job is to investigate incidents. The agent is built on Managed Agents, Anthropic's platform, and the session's stated outcome is a running agent.